**Get Artifact Activity in the Claude API**

The Claude API includes a beta endpoint named Get Artifact Activity, which belongs to the organization analytics API. It reports on the creation of artifacts for one given day, and it divides that activity by MIME type. A MIME type is a standard label for the format of a piece of content, so the breakdown separates a day's artifact-creation activity according to content format.

The endpoint is called with the HTTP method GET at the following path:

```
GET /v1/organizations/analytics/artifacts
```

Reading the path from left to right shows where the endpoint sits. After the `v1` prefix comes `organizations`, followed by `analytics`, and the final segment, `artifacts`, names the subject of the report.

Three points define what Get Artifact Activity returns. The thing being measured is artifact-creation activity. The period covered is a given day. The dimension along which the results are broken out is MIME type.

Anthropic documents this endpoint under the heading "Artifacts" in the beta portion of the Claude API reference, at https://platform.claude.com/docs/en/api/beta/organization/analytics/artifacts, where it is described in one sentence: "Get artifact-creation activity for a given day, broken out by MIME type."